Twenty-four to 48 hours after a company reports is the window for publishing a quarterly earnings update, and a report that appears 5 or more days after earnings loses relevance. Both timing rules belong to best-practices.md, the guide that accompanies the earnings-analysis skill in Anthropic's earnings-reviewer plugin (GitHub repository anthropics/financial-services). The first appears there as a tip for success and the second as a mistake to avoid.